While reading logs for a freight-quoting service, an engineer notices that some failed Claude API calls were attempted three times and others only once. She wants to know the rule before filing a bug.

The Claude API SDKs make this choice after every failed attempt. First they look for the `x-should-retry` response header, whose value is `true` or `false`. When it's there, it decides the matter: a 500 that arrives with `x-should-retry: false` is not sent again.

Without that header, the SDK falls back on a fixed list. It retries connection errors, timeouts, and responses with status 408, 409, 429, or anything from 500 upward. A 400 or 401 isn't on the list, which explains single attempts in the logs.

Go users have one exception to remember: the Go SDK retries some create methods in fewer cases.